Anthropic's guide "The AI Investment Firm" describes a middle-office use case in which Claude checks outside statements against an investment firm's own figures. Claude compares broker and administrator statements with the internal numbers and cites each discrepancy by page. The task falls under the use case the guide titles "Checking reports, notices, and confirms against the firm's records".